**One mechanism for asking MCP users for information**

Collecting data in a client-rendered form and sending a user to an external page look different, yet both exist to gather information from users. Giving each its own protocol mechanism was judged likely to cause confusion and errors, while a single `mode` parameter, `"form"` or `"url"`, keeps the patterns distinct. On that reasoning, the standalone out-of-band mechanism considered at first was dropped, and Model Context Protocol proposal SEP-1036 (created 2025-07-22) introduced URL mode inside the existing elicitation specification. The proposal does not reflect protocol changes made after it became Final.